**After a gateway's targets or tools change**

A change to the tools on an Amazon Bedrock AgentCore Gateway, or to the targets that provide them, is the moment to review an agent's per-tool settings. In the Claude Managed Agents beta on Amazon Bedrock, those settings attach to MCP tools by exact name, and a name that no longer matches leaves the tool on the toolset's `default_config` without any error. Consult the gateway's tool list after each such change and verify every name in the MCP toolset's `configs` entries against it.